**Why a line-by-line translation from Python breaks in TypeScript**

Copying a Claude API error handler clause for clause from the Anthropic Python SDK to the TypeScript SDK goes wrong in two places. Python's general HTTP clause names `APIStatusError`, a class that TypeScript lacks, so it must be swapped for `Anthropic.APIError`. Python also handles network failures after that general clause, but in TypeScript the network class is a subclass of `APIError` and must be tested with `instanceof` before it.

```
Python:      NotFoundError -> RateLimitError -> APIStatusError -> APIConnectionError
TypeScript:  NotFoundError -> RateLimitError -> APIConnectionError -> APIError
```